**`client.beta.organization.telemetry_destinations`: create, retrieve, update (Anthropic Python SDK, beta)**

`client.beta.organization.telemetry_destinations` manages an organization's telemetry destinations in the beta namespace of the Anthropic Python SDK. Three of its methods return a `BetaTelemetryDestination`: `create(**params)`, which calls POST /v1/organizations/telemetry_destinations; `retrieve(destination_id)`, which calls GET /v1/organizations/telemetry_destinations/{destination_id}; and `update(destination_id, **params)`, which calls POST /v1/organizations/telemetry_destinations/{destination_id}. In the example, `client` is the SDK client and `params` is a dictionary of request parameters.

```python
created = client.beta.organization.telemetry_destinations.create(**params)
fetched = client.beta.organization.telemetry_destinations.retrieve(destination_id)
updated = client.beta.organization.telemetry_destinations.update(destination_id, **params)
```